Two OpenTelemetry settings for the same Claude API client, its tracer provider (the creator of spans) and its traces content mode, can be configured in one step with the Anthropic Go SDK. Each setting is a client option, and the options are listed as consecutive arguments when the client is constructed. The provider goes in through `option.WithTracerProvider` and the mode through `option.WithOpenTelemetryTracesContentMode`, both inside `anthropic.NewClient`:

```go
client := anthropic.NewClient(
    option.WithTracerProvider(provider),
    option.WithOpenTelemetryTracesContentMode(option.OpenTelemetryContentModeContent),
)
```